**`organization_media_urls_disabled`**

`organization_media_urls_disabled` is the error code that a Claude Messages API request fails with when it includes an image or PDF with a `url` source while the organization's **Allow images and PDFs by URL** setting is turned off. In a message batch, each such request gets an `errored` result. Base64-encoded sources and `file_id` sources from the Files API keep working. The setting exists only on the Claude API, Claude Platform on AWS, and Claude Models on Google Cloud (Anthropic managed).